At a wedding-planning marketplace, a configuration job reapplies every bot identity's settings on each run, role included. One identity already holds the administrator role, yet the job cannot write that same value back.

The job authenticates to the Claude Admin API with a federated token, which Workload Identity Federation (WIF) mints to act as a service account. A federated token cannot set `organization_role` to `admin` on a new or an existing service account, even one that is already `admin`. That role is set with an interactive token, obtained from a person's own login, or in the Claude Console.

The role matters because a federation rule with `oauth_scope: org:admin` must target a service account whose `organization_role` is `admin`. The marketplace assigns it through one of those two routes and stops sending `admin` from the unattended job.